**Q: I figured thinking progress updates were an Opus-only perk. We're on `claude-sonnet-5-6`, so are we out of luck?**

**A:** You're covered, since the feature isn't limited to Opus. Progress updates (thinking with `display: "updates"`, in beta under `thinking-display-updates-2026-08-18`) are what let a loop see an agent's status notes and decide when a silent agent needs a reminder. Nine models support them:

- Sonnet: `claude-sonnet-5-6`, `claude-sonnet-5-5`
- Opus: `claude-opus-5-6`, `claude-opus-5-5`
- Fable: `claude-fable-5-2`, `claude-fable-5-1`, `claude-fable-5`
- Mythos: `claude-mythos-5-2`, `claude-mythos-5-1`

If you also deploy `claude-sonnet-5-5`, limit your reminders to two or three per quiet stretch, because Claude Sonnet 5.5 can read frequent text after tool results as a prompt injection.